A connection reset or TLS handshake error on an API request prompts Claude Code to load its client certificate and key again and retry using whatever new pair it finds. That behavior lets you swap mutual TLS (mTLS) credentials in a live session: overwrite the two files, keep their paths unchanged, and no restart is needed. Versions earlier than v2.1.232 lacked this re-read on connection errors and held on to the old pair until a restart or the next time settings were applied. The paths to keep are those in `CLAUDE_CODE_CLIENT_CERT` and `CLAUDE_CODE_CLIENT_KEY`.